**Bringing an Opus 5.6 agent to Azure**

A marina-management product has Claude Opus 5.6 reserve guest slips on other harbors' websites. It runs on Claude Platform on AWS, and a new client wants the same agent on Microsoft Foundry (hosted on Azure). The developer expected to copy the configuration unchanged.

The agent relies on the browser use tool, the `browser_toolset_20260801` client toolset that drives a browser operated by the application. Through the Messages API, Claude Opus 5.6 supports the tool on Claude Platform on AWS and on Amazon Bedrock (bedrock-runtime). Azure-hosted Foundry does not list Claude Opus 5.6 for it. The Opus models listed there are Claude Opus 5.5, Claude Opus 5 and Claude Opus 4.8, so the Azure deployment takes one of those. Microsoft Foundry (hosted on Anthropic) is a separate option, and it does list Claude Opus 5.6 for the tool.